# Specification: pre-flight checks for the `thinking` parameter

This specification lists rules for a small validator that inspects Claude Messages API requests before they are sent. It covers adaptive thinking (`{"type": "adaptive"}`), where Claude determines when and how much to think, and legacy manual extended thinking (`{"type": "enabled", "budget_tokens": N}`).

**Rule 1: no manual thinking on Claude 4.7 or later.** Reject `type: enabled` for these models, because the API answers it with a 400 error, and suggest `type: adaptive`. Claude Opus 4.7 (`claude-opus-4-7`) and Claude Opus 4.8 (`claude-opus-4-8`) fall under this rule. Both have thinking off by default and support the adaptive mode only.

**Rule 2: allow either type on the 4.6 models.** Claude Opus 4.6 (`claude-opus-4-6`) and Claude Sonnet 4.6 (`claude-sonnet-4-6`) accept adaptive and manual thinking. They think only when `thinking` is set.

**Rule 3: keep the budget below `max_tokens`.** `budget_tokens` must be less than `max_tokens`, which leaves room for the response. Skip this check when the request uses interleaved thinking, the one exception.

**Rule 4: handle Claude Sonnet 5.5 separately.** On `claude-sonnet-5-5`, `disabled` returns a 400 error. The type that turns off up-front thinking, which comes ahead of the response, is `between_tools`. It is sent at `high` effort or below and takes no other field.

Test cases:

| Model | `max_tokens` | `thinking` | Verdict |
| --- | --- | --- | --- |
| `claude-opus-4-8` | 16000 | `{"type": "enabled", "budget_tokens": 8000}` | Reject (rule 1) |
| `claude-sonnet-4-6` | 16000 | `{"type": "enabled", "budget_tokens": 8000}` | Pass |
| `claude-sonnet-4-6`, not interleaved | 8000 | `{"type": "enabled", "budget_tokens": 8000}` | Reject (rule 3) |
| `claude-sonnet-5-5`, `medium` effort | 1024 | `{"type": "between_tools"}` | Pass |
| `claude-sonnet-5-5` | 1024 | `{"type": "between_tools", "display": "summarized"}` | Reject (rule 4) |